**Do I have to learn each breakout separately to facilitate the Claude Agent SDK workshop? I was told they're all different.**

The scenarios differ, but the structure is identical. Every breakout under `02-breakouts/` in anthropics/agent-sdk-workshop, the workshop for the Python Claude Agent SDK, has the same four parts:

```
config.py
run.py
README.md
data/
```

All of them also run on one common runner in `_shared/`. This symmetry is a deliberate design principle: a facilitator who has learned one breakout can lead any room. If you get to know customer-support, for instance, you'll find the same layout and runner in account-intelligence and sre-agent.